`otlpResourceAttributes` changed in Claude Desktop v6.28899.2 (2026-11-19) for third-party (3P) deployments. A `service.name` set in that key replaced `claude-code-desktop` in what Code sessions send to the organization's collector. As a result, dashboards that filtered on the old name stopped matching. Cowork and Chat were unaffected and still sent `cowork`.